**Matching Claude's participation to a Slack channel**

A team that wants Claude silent until @-mentioned picks `mention_only`. One that wants Claude to read along and help, pausing by itself when the channel is quiet or busy, picks `automatic`; `always_awake` gives the same behavior without those pauses, where it is enabled for the channel. For a threaded reply under each new top-level message there is `thread`, which must be enabled for the channel and works only after Claude has been used in it. These are the types of Claude Tag's `reply_mode` setting in the beta Claude API.

```json
{
  "slack": {"channel_id": "C0456EFGH", "workspace_id": "T0123ABCD"},
  "settings": {"reply_mode": {"type": "automatic"}}
}
```